Output on stderr from a plugin's install command now leads to a warning where Claude Code used to report success, in `/plugin` as well as in `claude plugin install`. A submodule mismatch has a harder result: if a git submodule sits on a commit other than the one recorded by its repository, the marketplace or plugin install fails. Both behaviors arrived with Claude Code 2.1.323.